**So in Anthropic's re:Invent 2025 long-horizon coding agent demo, how does a GitHub issue actually turn into a running agent? What notices it?**

A scheduled GitHub Actions workflow notices it. In the archived anthropics/riv2025-long-horizon-coding-agent-demo repository, a build begins when a team admin approves an issue with a rocket (🚀) reaction. The workflow `issue-poller.yml` runs on a cron schedule every 5 minutes, picks up the approved issue and triggers a second workflow, `agent-builder.yml`. That workflow uses the script `invoke_agent.py` to invoke the Bedrock AgentCore Runtime, the AWS container runtime that hosts the agent, in the `us-east-1` region.